A strategy board game opponent plays long matches and drops all but its most recent reasoning from the history. Its moves are as good as ever, but the stronger model it consults keeps getting billed for context that should have been reused.

The cause is an interaction between two Claude Messages API features. The advisor tool (beta, header `advisor-tool-2026-03-01`) has a `caching` option for the advisor model's transcript, which relies on a stable prefix. Context editing's `clear_thinking` removes earlier thinking according to its `keep` value.

Any `keep` value other than `"all"` shifts the transcript quoted to the advisor on each turn, and the advisor-side cache misses. The damage is to cost only. Advice quality is unaffected, which explains the unchanged play.

Setting `keep: "all"` in the `clear_thinking` configuration preserves advisor cache stability.